An incident responder at a logistics firm spends her mornings in an AI assistant and wishes it could see what her company's security platform knows about their cloud software. Her company uses Reco, and the Claude marketplace lists a Reco connector for this purpose. The listing describes it as "SaaS & AI security context for AI-native investigations," where SaaS means software delivered as a service.

The connector works through Reco's MCP server, the component that exposes Reco's tools to Claude. According to the listing, that server connects Claude directly to the customer's tenant, meaning her organization's own Reco environment. To begin, she opens the Reco page in the Claude marketplace and selects "Add to Claude," which opens in a new tab. Her investigations in Claude can then draw on her own company's Reco data.